Someone looking into a Timebase Historian may need to learn which datasets exist and which tags one of them contains, and then, for a particular tag, what it measures, what units it uses and what its most recent value is. Datasets hold tags in this time series historian. The Claude marketplace plugin for Timebase Historian covers these lookups with a skill that locates datasets and tags and describes their contents, called `find-tags`.